**One provider block or two?** My Anthropic Terraform config creates a team's workspace, service account, federation issuer and federation rule. I've seen an aliased `admin` provider elsewhere. Required?

For those resources alone, one is enough. Use the default block and sign in with `ant auth login --profile admin --scope org:admin` before applying. On the Claude API, you need the second, aliased block only if the configuration also manages Managed Agents resources in a workspace that already exists:

```hcl
provider "anthropic" {
  alias           = "admin"
  organization_id = var.organization_id
  profile         = "admin"
}
```

Organization resources then set `provider = anthropic.admin`, and the default block uses a workspace login. A workspace that Terraform creates is a different case: managing Managed Agents resources there takes two separate configurations.